A site reliability engineer has been trying temporary rules on one sandbox and cannot remember whether she removed them all. She wants to know if it now allows more than the policy file does.

The NVIDIA OpenShell quickstart for Claude Managed Agents (anthropics/claude-quickstarts) calls this drift and checks it with `openshell-prover`. She fills the `SESSION_ID` and `ENVIRONMENT_ID` placeholders to make a boundary file, exports the live policy, and compares them:

```sh
sed -e "s/SESSION_ID/$session/" -e "s/ENVIRONMENT_ID/$environment/" policy.yaml > boundary.yaml
openshell sandbox get "$sandbox" --policy-only > sandbox.yaml
openshell-prover check sandbox.yaml --boundary boundary.yaml
```

`result: within_boundary` with exit 0 means the sandbox allows nothing the file does not. `result: exceeds_boundary` names a counterexample, such as `example.com:443`, and exits 1. Any exit code other than 0 counts as drift. The prover only compares two policies, so it says nothing about what an agent did.